Deciding between Google Cloud and Microsoft Foundry does not change which models can run your tools from Claude-written code, provided you use the offerings listed for it. Those are Claude Models on Google Cloud (Anthropic managed) and Microsoft Foundry (hosted on Anthropic). A model such as Claude Mythos 5.2 or Claude Sonnet 4.6 is listed on both, and Claude Mythos Preview is listed on neither. In each case the Messages API delivers the feature, which is called programmatic tool calling.